On a research lab's network, long answers in Claude Code sometimes pause for six or seven minutes and then get aborted. Tomás, who maintains the lab's workstations, wants one knob that gives quiet streams more time.

`CLAUDE_STREAM_IDLE_TIMEOUT_MS` is that knob. It sets the timeout of both streaming watchdogs in Claude Code: the event-level one, which aborts when no response events parse, and the byte-level one, which aborts when no bytes arrive. He sets ten minutes before launching:

```bash
export CLAUDE_STREAM_IDLE_TIMEOUT_MS=600000
```

The value has bounds. Claude Code raises anything below 5 minutes to 5 minutes, so the variable can't make the watchdogs fire after one minute. For the byte-level watchdog, the value is capped at 30 minutes. On Claude Code v2.1.328 or later, a value above 5 minutes also lengthens the body idle timeout, a separate 5-minute no-bytes timer on some providers, up to 30 minutes.